**Troubleshooting: a paid Claude account appears as free**

*Symptom.* You paid for Claude Pro, Max, or Ultra, but the account you are signed in to does not reflect the paid plan.

*Cause 1: a different email address.* The paid account may have been created with another email. Try signing in with any alternative address that you might have used when you subscribed.

*Cause 2: a failed payment.* When a payment method fails, the account can be downgraded. For a subscription bought on the web, open Settings > Billing and confirm the status of your recent payment. If the card or billing details need fixing:

1. Click "Update" next to the default payment method.
2. Enter the corrected billing details or a new card in the form.
3. Click "Update" again to save.

A new card entered this way becomes the default payment method, and the updated method is charged when the subscription next renews. The replacement has to be a credit or debit card, since those are the only payment types accepted for web subscriptions.

*If you subscribed on a phone or tablet app.* A plan bought through Claude for iOS or Claude for Android is paid through the Apple App Store or Google Play. Your payment method and receipts are managed in your app store account, so that is where to change how you pay. The payment options available to you there are set by the Apple App Store or Google Play.